**Does creating a session in Claude Managed Agents kick off the agent automatically? I assumed it would begin from the agent's system prompt.**

Not unless you supply events. In Claude Managed Agents (beta), a create request without `initial_events` registers the session and starts no work. There are two ways to hand over a task. You can send a user event, such as a `user.message`, to the session after creating it. Alternatively, put the first event in the create request through `initial_events` (`initialEvents` in Java and PHP, `InitialEvents` in C# and Go), an optional array of events processed in order. With a non-empty list, the agent loop starts in that same call and the session is created directly in the `running` status.